**Finding the input parameters of a custom tool**

The parameters that a custom tool accepts are described by a JSON Schema, and Terraform receives that schema as a String value rather than as nested attributes. Anyone listing Claude Managed Agents with the beta Anthropic Terraform provider can read it, but not set it, through the `anthropic_beta_agents` data source. The attribute that holds it is `input_schema`, found at this path:

```
items.tools.custom.input_schema
```